Four things must all match before a TRES Finance rollup rule claims a sub-transaction: the wallet (`belongsTo_In: [internal_account_id]`), the asset key (`asset_In: [asset_id]`), the `platform` and the `balanceFactor`. Derived, locked and synced sub-transactions are left out, along with any that are already rolled up (`excludeRollups`). Optional fields tighten the selection further: `method_ids`, `min_amount`, `max_amount`, `subtx_type`, `sender_identifier`, `recipient_identifier`, `original_sender_prefix` and `original_recipient_prefix`. This account of rule selection comes from the `tres-rollup-review` skill in the TRES Finance plugin for Claude Code.